Claude Opus 4.7 marks the dividing line for converting Claude tokens into words, because the current tokenizer was introduced with that model. Under the current tokenizer, 1M tokens corresponds to roughly 555k words, or about 2.5M Unicode characters. Claude models from before it fit approximately 750k words into 1M tokens. All of these figures are rough estimates for judging how much text a 1M-token context window can hold.